**Field guide: what an Enterprise Admin API key can remove**

When reviewing the scopes (permissions) on an Enterprise Admin API key, it helps to ask what each one can take away. Four scopes are examined here from that angle.

**User content.** `delete:compliance_user_data` belongs to the Compliance API and operates only while that API is on. Its targets are chats, files, projects, project documents, and code artifacts such as Claude Docs documents. A chat deletion carries the chat's other artifacts with it, yet the code artifacts remain, so a job meant to clear them cannot rely on deleting chats alone.

**Plugins.** A publishing pipeline typically wants `write:plugins` in order to upload plugins and versions, choose which version members are served, or change installation settings. That same Plugins API scope deletes plugins, members' personal ones included. A pipeline that merely reads plugin settings or downloads files can use `read:plugins`.

**Claude Code settings.** In the beta Claude Code Managed Settings API, `write:claude_code_managed_settings` can delete a group's settings and clear the default settings. It also creates or replaces group settings, sets or replaces the defaults, reorders groups, and switches between organization-wide and by-group application. Its effect stops at the organization in which the key was created.

**Slack access.** Claude Tag is Claude working as a teammate in Slack, and a Bundle is a named set of access, such as connectors and repositories, for a channel or workspace. `write:claude_tag` removes channels and detaches Bundles. It also sets channels up, attaches Bundles, changes settings, and edits a Bundle's instructions, repositories, plugins, credentials, and domains. For viewing only, `read:claude_tag` is the scope to pick.